**`Get-Process -Name claude` before a Claude Desktop on 3P backup**

`Get-Process -Name claude -ErrorAction SilentlyContinue` lists the `claude` processes running on a Windows device. An administrator who is backing up user data folders for Claude Desktop on third-party (3P), ahead of a package change, runs it in an elevated Windows PowerShell session before copying anything. Copying starts only when the command lists nothing.

```powershell
Get-Process -Name claude -ErrorAction SilentlyContinue
```